# Design note: isolating a CI agent built on the Claude Agent SDK for Python

**Goal.** A review agent runs in a CI/CD pipeline and should behave the same way whatever settings files happen to be on the build machine.

**Settings.** The default for filesystem settings (`settings.json`, `CLAUDE.md`, slash commands and subagents) has changed between releases:

| SDK version | Behavior |
|---|---|
| 0.1.0, until 0.1.53 | Not loaded automatically |
| Since 0.1.53 | Loaded unless the developer opts out |
| 0.1.60 or later | Opt out with `setting_sources=[]` |

The `setting_sources` option was added in 0.1.0. It names the settings locations to load, chosen from `["user", "project", "local"]`, and it was introduced to improve isolation for CI/CD, testing and production deployments. This design requires SDK 0.1.60 or later and passes an empty list.

**System prompt.** Version 0.1.0 stopped including the Claude Code system prompt by default, so that developers control agent behavior fully. Since this agent reviews code and the team wants that prompt, the configuration asks for it by preset.

```python
from claude_agent_sdk import query, ClaudeAgentOptions

options = ClaudeAgentOptions(
    system_prompt={"type": "preset", "preset": "claude_code"},
    setting_sources=[],
)
```

**Subagents.** With filesystem settings switched off, the pipeline's subagents should not live in files. Programmatic subagents, also new in 0.1.0, cover this: the `agents` option defines subagents inline in code, so they can be created dynamically with no filesystem dependency.

**Alternative considered.** Passing `setting_sources=["project"]` would load the project location and leave out the user and local ones.